**Which resource needs create, get, list, watch, delete and patch on the claim path**

To make a claim for each session, list the claims at startup, annotate them and remove the ones whose session is terminated or missing, `cma-dispatcher` needs broad rights over one Kubernetes resource. In claim mode (`-claim-mode sandbox_claim`), Anthropic's dispatcher for CMA sandbox pods gets those rights from a namespaced Role rule with the verbs create, get, list, watch, delete and patch. The resource in that rule is `sandboxclaims`, and its API group is `extensions.agents.x-k8s.io`.